A notice at launch, then a different model

Aisha, a graduate student using her lab's Google Cloud account, opens Claude Code and sees a notice about her model. When she runs `/status`, the session is on an older version than she expected.

This is how Claude Code responds on Google Cloud's Agent Platform and Amazon Bedrock when its built-in default model is unavailable, for instance because it isn't enabled in the account yet. After a startup check, the user sees a notice and the session falls back to an earlier version of the default model. There is one further step: when the default is an Opus model and no Opus version is available, the session falls back to the default Sonnet model.

The lab's administrator can choose the version deliberately by pinning a model the account has enabled:

```bash
export ANTHROPIC_DEFAULT_OPUS_MODEL='claude-opus-4-8'
```